A graduate student opens a fresh Jupyter environment to try image description with Claude through LlamaIndex. Instead of guessing package names one import at a time, he wants the full setup list up front.

The Claude Cookbook "Multi-modal" notebook from March 8, 2024, which is written in Python, begins by installing five packages with `%pip install`:

```
%pip install llama-index
%pip install llama-index-multi-modal-llms-anthropic
%pip install llama-index-embeddings-huggingface
%pip install llama-index-vector-stores-qdrant
%pip install matplotlib
```

After these five lines, the notebook imports `AnthropicMultiModal`, LlamaIndex's class for image understanding with Anthropic models, from `llama_index.multi_modal_llms.anthropic`. It also uses `matplotlib` to display each sample image with `plt.imshow(img)` before sending it to the model. The student can paste the five commands into his first cell and then follow the notebook's remaining steps.